A university IT developer builds a form that lets staff register service logins for Claude. Her error handler picks a message based on the code in each failed response. When someone pastes a very long name, the form shows a blank error.

The form talks to the Claude Tag API (beta, Claude Enterprise organizations only). A credential request outside a field limit returns `400` with no error code. A `display_name` over 255 characters does this, and so does an `allowed_hosts` list outside 1–100 entries. The cap of 100 credentials per Bundle behaves differently: it returns `400` with `credential_limit_exceeded`.

Her handler needs a fallback for a `400` that carries no code, and the form can check field limits before sending. When an add request has any refused field, the API stores nothing.